Hackathons, demo nights and workshops with guest speakers from Anthropic are what undergraduates in Anthropic's Claude campus program bring to AI builders at their schools. The workshops include both technical and non-technical sessions. These student leaders also pass along regular updates, tips and resources like API credits to their members. The group that each one sets up and leads, working with Anthropic, is called a Claude Builder Club.